**Will `rubric: STARTER_RUBRIC` work on a Managed Agents outcome event? It's just Markdown in a TypeScript template literal.**

Wrap it first. In Claude Managed Agents, the `rubric` field takes an object with `type: "text"` and the Markdown string in `content`:

```typescript
const STARTER_RUBRIC = `# Report rubric
- Every claim cites a source URL
`;

await client.beta.sessions.events.send(session.id, {
  events: [
    {
      type: "user.define_outcome",
      description: "Write a competitor-pricing report as report.md",
      rubric: { type: "text", content: STARTER_RUBRIC },
    },
  ],
});
```

The rubric sits beside `type: "user.define_outcome"` and a `description` of the deliverable, and the whole event is one item in the `events` array. The harness grades each iteration against that text. This event is the session's kickoff, so no `user.message` goes with it.